**Looking up addresses, emergency contacts and bank details**

Marisol, an office administrator, recently moved and isn't sure which address, emergency contact and bank account her employer has on file. Her company employs her through Remote, a global employment company, and she wonders whether an AI tool connected to Remote can reach this kind of record.

The Remote MCP connector, which Remote says gives AI tools a live, secure connection to its employment infrastructure, lists six tools for personal and banking data in the Claude marketplace on claude.com:

```
get_personal_information
get_home_address
get_emergency_contact
get_default_bank_account
list_bank_accounts
get_employee_personal_info
```

Going by their names, `get_home_address` and `get_emergency_contact` match her first two questions, while `get_default_bank_account` and `list_bank_accounts` concern banking. The other two, `get_personal_information` and `get_employee_personal_info`, cover personal details. The connector is added from its listing with "Add to Claude."